**Q: Guidepoint plugin for Claude: how many tools, and what are they called?**

One. The Guidepoint plugin's page in the Claude marketplace lists a single tool, named `search_library`. No other tool appears under its Tools heading. For context, Guidepoint bills the plugin as real-time access to trusted expert knowledge, and its listing says Claude pulls verbatim excerpts from 100,000+ compliance-reviewed expert interview transcripts, with a link to every source transcript placed inline so that the data can be verified.